`{"type": "adaptive"}` and an omitted `thinking` field are equivalent on any Claude model that thinks by default, such as Claude Opus 5.5 or Claude Sonnet 5. The equivalence covers two things in the Messages API: how the model behaves and how caching works. It doesn't extend to models with thinking off by default. On Claude Opus 4.8, for instance, the explicit value is what switches adaptive thinking on.